When should a PHP loop stop tailing a Claude Managed Agents event stream? Breaking on every idle event exits too early, because the session also goes idle when a call is paused for the application's answer. The exit test combines two checks: the event type is `session.status_idle`, and its stop reason type differs from `requires_action`. If the type is `requires_action`, streaming continues and each paused call gets its reply at its own event. Once the loop ends, call `$stream->close()`.

```php
foreach ($stream as $event) {
    $idle = $event->type === 'session.status_idle';
    if ($idle && $event->stopReason->type !== 'requires_action') {
        break;
    }
}
$stream->close();
```